**Hidden instructions in content that Claude Code reads**

A web page, file, or tool result can carry text planted to steer Claude into doing something you never requested. Trust verification and the permission system are among the protections Claude Code has against this. A session running in the `auto` permission mode also has its actions reviewed by a classifier and its tool results checked for suspicious content by a server-side probe. The attack these measures address is called prompt injection.